Some forum questions about Zoom come down to one underlying wish: getting a piece of data without making calls to many REST endpoints, perhaps 10 of them. For that situation, the Zoom plugin for Claude keeps a short guide on querying Zoom with GraphQL. The guide is an example file named `graphql-queries.md`, which belongs to the plugin's `rest-api` skill. The plugin itself is published in the `partner-built/zoom-plugin` directory of the anthropics/knowledge-work-plugins repository on GitHub.